The Claude Fable 5.2 migration guide also covers the Mythos line. It contains Anthropic's account of what changes when an application moves from Claude Mythos 5.1 (`claude-mythos-5-1`) to Claude Mythos 5.2. That move goes from an earlier release to the current Mythos model, which is version 5.2. Claude Mythos 5.1, the starting point of the migration, is limited to organizations verified through Anthropic's verification programs.